**What a pause does to a self-hosted agent**

Agent pause was added to self-hosted Claude Managed Agents on December 9, 2026. A single request has two effects: the agent's running sessions are interrupted, and new work is refused until you unpause the agent. A pause is not a guaranteed full stop, because some work can continue while it is in effect.